**Editing a user profile with a `gcloud` access token**

Teams that reach Claude through a Google Cloud project authenticate a user profile edit with the output of `gcloud auth application-default print-access-token`. The token goes in the `Authorization` header next to the API version:

```
Authorization: Bearer $(gcloud auth application-default print-access-token)
anthropic-version: 2026-10-21
```

The POST target places the usual `/v1/user_profiles/` path, followed by the profile's `uprof_...` ID, after a project-specific prefix:

```
https://claude.googleapis.com/v1/projects/$ANTHROPIC_GOOGLE_CLOUD_PROJECT/locations/global/claudeOrganization/invoke/v1/user_profiles/$USER_PROFILE_ID
```

Together these make up the Update User Profile call for Google Cloud (Anthropic managed).